A construction firm's purchasing agent uses the Claude API to pay suppliers after a site manager signs off. The developer's shortcut was an `approved` field on the payment tool, which Claude sets once it has seen the sign-off in the conversation.

That design trusts the wrong party. With async tools, whose results can arrive long after the call, Claude sometimes treats text from another tool's output as the pending result. A forged sign-off could then set the field.

The application should refuse the risky call until its own records show that the approval or check passed. Those records must be filled from the approver or the checking system itself, never from anything that Claude sends or from text that a tool passes on. Here, the manager's approval system writes the record, and the payment function reads it before paying.